# Decision guide: which Claude Desktop keys match your inference provider

Claude Desktop's baseline managed configuration, listed under v1.3036.0 (2026-04-16), grouped inference settings by key prefix. The names below are MDM keys, used for plist or registry deployment.

**Keys without a provider prefix.** The enum `inferenceProvider` named the inference provider. `inferenceModels` held the model list as an array whose entries were strings or objects, and the string `deploymentOrganizationUuid` held the organization UUID.

**If requests go through a gateway,** the baseline strings were `inferenceGatewayBaseUrl` for the base URL and `inferenceGatewayApiKey` for the API key.

**If the organization uses Vertex AI,** seven strings began with `inferenceVertex`. `inferenceVertexProjectId` and `inferenceVertexRegion` gave the GCP project ID and region, and `inferenceVertexBaseUrl` gave the base URL. `inferenceVertexCredentialsFile` was the path to a GCP credentials file. The OAuth settings were `inferenceVertexOAuthClientId`, `inferenceVertexOAuthClientSecret` and `inferenceVertexOAuthScopes`.

**If the organization uses Bedrock,** five strings applied: `inferenceBedrockRegion`, `inferenceBedrockBaseUrl`, `inferenceBedrockBearerToken`, `inferenceBedrockProfile` for the AWS profile name and `inferenceBedrockAwsDir` for the AWS config directory. A tier choice arrived after the baseline, when v1.5186.0 (2026-04-28) added the enum `inferenceBedrockServiceTier`. In JSON, for local-file or bootstrap remote configuration, it dropped the Bedrock prefix:

```json
{
  "inference": {
    "serviceTier": "<flex|priority>"
  }
}
```

**If the organization uses Azure AI Foundry,** the baseline had two strings, `inferenceFoundryResource` for the resource name and `inferenceFoundryApiKey` for the API key.